**When a federation target must belong to the workspace**

Workspace membership of the target service account is required for some workload identity federation rules in the Claude API and not for others. A rule with nothing but the legacy `workspace_id` binding leaves membership unenforced. For the others, the service account has to belong to the workspace that the OAuth access token is scoped to, with membership in the default workspace being implicit. The rules under this requirement are the `FederationRule` objects enabled via `workspace_ids` or `applies_to_all_workspaces`.